**Q: New to this. I know our Claude Tag Bundle by its name, but the calls want an ID. How do I get that in Python?**

List your organization's Bundles, the named sets of access for Claude in Slack, and match on `display_name`. Bundle IDs begin with `capp_`. Looping over the result pulls in further pages as needed, so you write no paging code. With an ID in hand, `retrieve` reads that one Bundle. Both calls belong to the beta Claude Tag API for Claude Enterprise organizations, and they need an Enterprise Admin API key with `read:claude_tag`.

```python
client = anthropic.Anthropic()

for bundle in client.beta.organization.claude_tag.bundles.list():
    print(f"{bundle.id}: {bundle.display_name}")

bundle = client.beta.organization.claude_tag.bundles.retrieve(
    "capp_011CZkZjLP1cWxj5EtMmdgbq"
)
```